A pooled budget in Claude is one monthly amount shared by a group on an Enterprise account. Anthropic says the arrangement makes people who use Claude heavily less likely to hit an individual limit early in the month while other members of the group leave budget unspent. The claim is about likelihood: a member can still be stopped, because each member keeps their own limit alongside the pool.